**Q: Max length for an MCP tool name?**

Under SEP-986, the Model Context Protocol (MCP) proposal on tool name format created on 2025-07-16, a tool name SHOULD be 1 to 64 characters long, with both ends inclusive. A single-character name fits the range, and so does a name of exactly 64 characters; an empty name or one of 65 characters does not. The proposal picked this range because it is generous enough for most use cases while still preventing abuse. Note that SEP-986 has Final status and records the design as it was accepted, so changes made afterward are not in it. Confirm the limit against the current MCP specification and its changelog before you enforce it in code.